A parking-garage operator gives its assistant an `open_gate` tool. The engineer reasons that marking it for scripts only means it can never be triggered any other way, and deletes the server-side check on who may open a gate.

The marking is `"allowed_callers": ["code_execution_20260120"]`, part of programmatic tool calling on the Claude API (code execution tool `code_execution_20260120` or later, models such as `claude-sonnet-5-5`). This field shapes how the tool is presented to Claude, and it is validated against `tool_choice`. It does not block direct calls at the API level, so it must not serve as a security boundary. Claude is strongly guided to respect it, but a `tool_use` block with `"caller": {"type": "direct"}` can still arrive. The engineer should restore the permission check in the garage's own code and make the client able to process a direct call for every tool it defines, `open_gate` included.